**How many rate limits can one session request touch in the Compliance API?**

One, two, or three, depending on the endpoint. All `/v1/compliance/*` requests share a limit of 600 requests per minute for each parent organization.

Local session endpoints, which cover sessions that run on users' machines, count against that shared limit and nothing else.

Remote session endpoints, which cover sessions that run in the cloud, count against the shared limit and also a second request budget. That second budget is keyed to your parent organization too.

The remote session list adds one more layer when you pass `order_by=updated_at`. If the shared limit lets such a request through, it also counts against a lower limit that exists for that sort order.